**Output-token share and turns per task**

Output-token share and turns per task are two of the three signals in the round-0 diagnostic, the profiling step that precedes the model × effort grid in a Claude cost-reduction search. Neither calls for new eval runs. The baseline has already been repeated to set the noise bar, which shows how much results vary between runs, and both signals are read from the transcripts of those repeats. The remaining signal, effort sensitivity, does need fresh cells.